Where do OAuth tokens travel when you sign out of `ant`, Anthropic's CLI for the Claude API? From version 2.9.0 they are revoked as well as deleted locally, and the revocation goes to the `base_url` saved in the profile or, failing that, to the host in `ANTHROPIC_BASE_URL`. If the variable names a gateway or proxy, that host receives the tokens. The safe sign-out for the active profile therefore drops the variable for the one command: `env -u ANTHROPIC_BASE_URL ant auth logout`. Append `--all` to delete every profile.